A cautious CFO has been handed a colleague's spreadsheet of address names and does not want anything written to the company's TRES Finance account until he has seen what will go in.

The `tres-import-contacts` skill in the TRES Finance plugin for Claude Code builds in that pause. Once rows have been validated and filtered, it tells Claude to report four things: the total rows in the file, the rows skipped for a blank name, the rows to import, and any duplicates found. Claude then shows a preview table of the first 10 rows that will be imported, giving the address, name and tags of each, and asks the user to confirm before proceeding. The CFO can compare those counts and sample rows with the spreadsheet before he agrees.